**Handling `thinking` and `redacted_thinking` blocks**

`thinking` and `redacted_thinking` blocks are a common site of hidden edits on Claude API models with preserved thinking, which bind reasoning to its conversation and include Claude Fable 5.2, Claude Mythos 5.1 and Opus 5.5+. Review code that filters these blocks, reorders them, or retries a 400 by stripping them without recording that it did. The kept blocks must form a contiguous window of the original sequence, so a middle removal or reorder fails. Storing thinking text truncated or re-wrapped modifies the block, and a modified thinking block causes its own 400 error.